**Q: For inviting a phone user in Zoom's Windows Video SDK, I expect the country code and number go together in one field. True? And is there a struct for a view's dimensions?**

The first part is mistaken, because the country code and the number are separate fields. `InvitePhoneUserInfo` has three fields, `countryCode`, `phoneNumber` and `displayName`, and each one is a `const zchar_t*` string. For dimensions there is `ZoomVideoSDKViewSize`, which has integer `width` and `height` fields. The Zoom plugin's Windows API reference in anthropics/knowledge-work-plugins gives both definitions:

```cpp
struct InvitePhoneUserInfo {
    const zchar_t* countryCode;
    const zchar_t* phoneNumber;
    const zchar_t* displayName;
};

struct ZoomVideoSDKViewSize {
    int width;
    int height;
};
```

The phone helper is obtained with `getPhoneHelper()` on `IZoomVideoSDK`, the SDK's main interface.